The head of data at a snack company is asked whether the brand team may query shared shopper purchases through Claude. His questions are practical: could a casual question alter any records, could it reach another team's data, and could a sprawling request run without end?

The listing for Subtotal: For Brands, the Claude plugin for purchase history that consumers choose to share through Subtotal, addresses each point. It states that every answer is scoped to the user's own team's data and access settings. It also states that queries are read-only, with limits on rows, response size and run time; it gives no figures for those limits. Read-only applies to queries. The plugin has separate tools that change the account, and the listing says those are marked as write actions, or as destructive when they remove or overwrite something.